**My checkout hook's error message was replaced by a missing-branch report**

*My `checkout` hook writes its own failure reason to stderr, but a user of our Claude Code self-hosted environment was told a branch was missing. Where did that come from?*

The runner inspects the hook's stderr. Normally, when the `checkout` lifecycle hook (your replacement for the built-in clone and fetch) exits non-zero for a repository the session pushes results to, the session fails and the user sees the tail of stderr. There is an exception: if git's `couldn't find remote ref` text shows up in roughly the last 4 KB of that output, the runner reports a missing branch instead. Look for that git message in the hook's stderr. Self-hosted environments are in public beta for Team and Enterprise plans.